**`add_user_message` and `add_assistant_message`**

`add_user_message` and `add_assistant_message` are Python helper functions that build a message history for the Claude API. Each takes a list named `messages` and a string named `text`, wraps the string in a dictionary tagged with a role, and appends the dictionary to the list. The first uses the role `"user"` for the person's messages, while the second uses `"assistant"` for Claude's replies.

```python
def add_user_message(messages, text):
    user_message = {"role": "user", "content": text}
    messages.append(user_message)

def add_assistant_message(messages, text):
    assistant_message = {"role": "assistant", "content": text}
    messages.append(assistant_message)
```